# Decision guide: does the Government Entities provision apply to your Specialized Access grant?

This guide is for organizations that hold Specialized Access in Anthropic's Cyber Verification Program. The Government Entities provision lets a government authorization stand in for three of that level's security requirements.

**Are you a government entity?** If not, the provision is not for you, and you meet each Specialized Access requirement directly.

**Do you hold a FISMA Authority to Operate?** If so, check how it is assessed. It counts only when it comes with an annual independent Inspector General assessment against NIST SP 800-53. All parts of that condition matter: the assessment is yearly, it is an independent Inspector General assessment, and the standard is NIST SP 800-53.

**Do you operate under a different national scheme?** An equivalent national scheme can take the place of the FISMA Authority to Operate, and it satisfies the same three requirements.

## What either route changes

| Specialized Access requirement | Satisfied by the authorization? |
|---|---|
| Managed Devices and Malware Protection | Yes |
| Background Checks | Yes |
| Incident Procedure | Yes |
| Multi-Factor Authentication | No |
| Credential Management | No |
| Single Sign-On and Organization Accounts | No |
| Approved Users | No |
| Gateways | No |
| Customer-Operated Credential Systems | No |
| Revocation | No |
| Offboarding | No |
| Network Egress | No |

Every row marked No remains the entity's own obligation. A qualifying agency, for instance, still has to protect sign-in with phishing-resistant multi-factor authentication (a FIDO2/WebAuthn security key, a passkey, or a smartcard/PIV) and still has to remove departed or reassigned Approved Users, with their workload identities, from the Granted Workspace within 3 business days.